**Q: Regex grader in `claude plugin eval` won't match, but the string is right there in the trace. What should I check?**

Three things account for this in Claude Code plugin evals.

1. **The target.** A `regex` grader's default `target` is `last_message`, not the trace. To search the trace, set the `target` to `trace`.
2. **JSON escaping.** The `trace` target is JSON, one entry per line, so quotes appear as `\"`. A pattern written for bare quotes can miss text that looks identical when you read it.
3. **Regex syntax.** Patterns use JavaScript syntax, and inline `(?i)` isn't supported. Put case-insensitivity in the grader's `flags` option:

```yaml
target: trace
flags: i
```